**Q: I assumed skills, hooks and MCP connections in Claude Code all have to be set up by hand. Is that true?**

No, you can ask Claude Code in plain language to set up its own automation. For a recurring task, request a skill, which anyone on your team can run as a `/command`:

```text
create a /precommit skill for this project that runs the linter and tests, then drafts a commit message
```

For behavior that should repeat, such as formatting after each edit, ask for a hook:

```text
write a hook that runs prettier after every edit to a .ts or .tsx file
```

To connect an outside tool, ask for an MCP connection:

```text
connect our error tracker via MCP so you can read its stack traces directly
```